**Inspecting or blocking a worktree that Claude adds from the shell**

Suppose that during a Claude Code session Claude runs `git worktree add` as a Bash command, and you want to examine that command or stop it. The hook you might expect to fire, WorktreeCreate, stays silent for worktrees made this way. Since the command is a Bash tool call, the place to catch it is the event that runs on tool calls inside the agentic loop: add a `PreToolUse` hook whose matcher is `Bash`.